Two hundred product guides need reviewing, and Olu, who builds tooling for a publisher, wants one agent per guide. His first design, in the TypeScript Claude Agent SDK, has the main agent hand out the guides a few at a time, turn after turn.

That design stretches subagents past their best use. Subagents, the separate agent instances a main agent spawns for focused subtasks, work well for a few delegated tasks per turn. A run that coordinates dozens to hundreds of agents calls for dynamic workflows, which are used through the `Workflow` tool. The tool moves the orchestration into a script, and the runtime executes that script outside the conversation context.

Olu needs TypeScript Agent SDK v0.3.149 or later, where the `Workflow` tool is available. Adding `Workflow` to `allowedTools` auto-approves workflow runs. For a smaller job, such as three reviewers on one guide, ordinary subagents remain the right fit.